**Q: If I run the broken link skill from Ahrefs Skills - Automations.app, it goes and sets up redirects for every dead URL on my site, right?**

No. The skill, ahrefs-broken-link-reclamation, proposes fixes; it is listed as one of the plugin's twelve read-only Agent Skills. Its description in the Claude marketplace says it uses Ahrefs broken backlink data "to propose a small list of URL restorations or equivalent redirects." Two parts of your assumption differ from that wording. The output is a proposal, and the list is meant to be small, not an exhaustive sweep. The suggestions come in two forms: restoring a URL, or redirecting to an equivalent one.